**Seven PagerDuty areas with both a browse and a manage tool**

Seven areas of PagerDuty can be both browsed and managed from Claude: incidents, services, schedules, teams, event orchestrations, alert grouping and status pages. The manage tools are `manage_incidents`, `manage_services`, `manage_schedules`, `manage_teams`, `manage_event_orchestrations`, `manage_alert_grouping` and `manage_status_pages`. Their browse counterparts, in the same order, are `browse_incidents`, `browse_services`, `browse_schedules`, `browse_teams`, `browse_event_orchestrations`, `browse_alert_grouping` and `browse_status_pages`. All fourteen belong to the PagerDuty connector listed in the Claude marketplace.